Greeting Claude from PHP and printing the answer takes three steps: construct a client with an API key, create a message, and read the `content` of the result.

```php
<?php

use Anthropic\Client;
use Anthropic\Messages\Model;

$client = new Client(
  apiKey: getenv('ANTHROPIC_API_KEY') ?: 'my-anthropic-api-key'
);

$message = $client->messages->create(
  maxTokens: 1024,
  messages: [['role' => 'user', 'content' => 'Hello, Claude']],
  model: Model::CLAUDE_OPUS_5_6,
);

var_dump($message->content);
```

The request sets `maxTokens` to 1024 and picks the model with `Model::CLAUDE_OPUS_5_6`. This is a minimal program for the Anthropic SDK for PHP, which assumes PHP 8.1.0+ and an installed PSR-18 HTTP client.